"Deploying Claude Enterprise with Confidence," a course on Claude Academy, assumes no prior exposure. Having Owner access to a Claude Enterprise organization is helpful, because it lets the learner work along with the lessons on the five organization-wide rollout decisions, which take Owner-level access. It is not a requirement, though, and the course can be finished without it.